The `cma-server` Helm release is returned to the old server chart during a Kubernetes rollback of self-hosted Claude Managed Agents. Run this in a second terminal, from the top directory of the old release's archive:

```bash
helm upgrade cma-server kubernetes/server/chart --namespace cma-server -f cma-server-values.yaml --wait
```

While Helm waits, the first terminal reads the migration log, with `$server` set to the server Deployment's name:

```bash
kubectl -n cma-server logs job/$server-migrate
```

If you use autoscaling, this usual `helm upgrade` doesn't start the stopped servers.